**When a Terraform provider block must omit `workspace_id`**

A workspace pin isn't allowed in every Anthropic Terraform provider block. Whether `workspace_id` can be set depends on the credential that the block uses. It has to be left out with an Admin API key, with a federation token scoped only to `org:admin`, and with a login token scoped only to `org:admin`. The provider classes these three as organization-level credentials. On the Claude API, `organization_id` is still mandatory in those blocks.